**Dynamic workflows: configuration in Claude Managed Agents**

Dynamic workflows entered beta for Claude Managed Agents on October 9, 2026, with the `managed-agents-2026-04-01` beta header. They let an agent write a workflow, a program that runs many agents in phases and combines their results. To switch them on, give the agent's `multiagent` field this value:

```json
{"type": "multiagent_20261001", "workflows": {"type": "enabled"}}
```

The feature is meant for work made of many pieces, with the review of hundreds of documents as a typical case.